**Calling List Service Accounts with curl**

List Service Accounts, a beta organization endpoint of the Claude API, is documented with the curl call below. It sends the `anthropic-version: 2026-10-21` header and an `Authorization: Bearer` header. Although the variable is named `$ANTHROPIC_API_KEY`, its value must be an OAuth access token with the `org:admin` scope, because Admin API keys are not accepted.

```bash
curl https://api.anthropic.com/v1/organizations/service_accounts \
    -H 'anthropic-version: 2026-10-21' \
    -H "Authorization: Bearer $ANTHROPIC_API_KEY"
```